**Q: Which API call actually creates the on-chain wallets in Tres, and what comes back?**

The `tres-wallets-upload` skill in the TRES Finance plugin for Claude Code calls the GraphQL mutation `updateBatchInternalAccounts` through the TRES MCP, passing a list of `InternalAccountInput` objects:

```graphql
mutation UpdateBatchInternalAccounts($internalAccounts: [InternalAccountInput]) {
  updateBatchInternalAccounts(internalAccounts: $internalAccounts) {
    internalAccounts {
      id
      name
      identifier
      parentPlatform
      status
    }
    validationResults {
      iaIdentifier
      validationResult {
        issueType
        errorMessage
      }
    }
  }
}
```

The response has two parts. `internalAccounts` gives each wallet's `id`, `name`, `identifier`, `parentPlatform` and `status`. `validationResults` pairs an `iaIdentifier` with a `validationResult` that holds an `issueType` and an `errorMessage`, which the skill tells Claude to surface to the user.